**`grep "= 0"` for listing required Zoom SDK methods**

`grep "= 0"` run on an SDK header lists its pure virtual methods, the ones marked `= 0` that an implementing class must provide. The Zoom plugin's build-errors guide, in Anthropic's knowledge-work-plugins repository, shows it against `meeting_service_interface.h`. It recommends the check because versions of the Zoom Windows SDK may have different required methods, so the headers of the specific version in use should always be consulted.

```bash
# Search for pure virtual methods in interface
grep "= 0" SDK/x64/h/meeting_service_interface.h
```